The dedicated Zoom Docs MCP (Model Context Protocol) server, bundled in the Zoom plugin for Claude as `zoom-docs-mcp`, offers two endpoints on `mcp.zoom.us`:

| Transport | URL |
|---|---|
| Streamable HTTP (recommended) | `https://mcp.zoom.us/mcp/docs/streamable` |
| SSE (fallback) | `https://mcp.zoom.us/mcp/docs/sse` |

The plugin's `zoom-mcp` skill recommends the first and keeps SSE (Server-Sent Events) as the fallback.